After an apply modifies a Claude Managed Agents agent, which definition does a session get? That depends on how the session refers to the agent. With only the agent's ID, it uses the newest published version. With a version named too, it stays on the one it named. The Anthropic Terraform provider publishes a version for every change to the agent, counting up from 1, and exposes the number as the `version` attribute of the beta resource `anthropic_beta_agent`.